Instructions that helped Claude Fable 5.1 or Claude Opus 5.5 do not always carry over to a newer model. In tests Anthropic ran on Claude Fable 5.2, certain older prompt lines and harness interventions turned out to be expensive, to cause unintended behavior, or to be inert. For that reason, a team moving an application to Claude Fable 5.2 should reread its system prompts, skills, agent files and harness code (the code that drives the model's requests) instead of copying them over unchanged. That step is the review of prompts and harnesses designed for earlier models.